A team eager to cut a Claude app's cost may want to jump to the lever that looks most promising and return to earlier steps afterward. In an eval-driven search that shortcut backfires, since whatever ran before the postponed step may be corrupted or wasted. Cost figures gathered before confirming that prompt caching is healthy are one case. The safeguard is the search order, which gives each step a fixed position to be followed in sequence.